**No shorter deprecation window for immature MCP features**

A less mature feature in the Model Context Protocol specification does not qualify for faster retirement because of its maturity. Each feature in the Active state faces the same twelve-month minimum in the Deprecated state before removal, apart from a SEP that shortens it for a security risk. An Experimental tier, with a reduced window or none at all, was mentioned only as a possibility for a later proposal. The policy that set this uniform floor and deferred the tier question is SEP-2596, Specification Feature Lifecycle and Deprecation Policy, created 2026-04-17.